**Restrict to your organization (Team)**

**Restrict to your organization** is what the Claude Tag access toggle is called on the Team plan. Turning it on means that only Slack users with a Claude account in the organization can use Claude. It has one exception to keep in mind: in Slack Connect channels, the Team toggle doesn't always require sign-in. The toggle starts out off.